**Questions and answers: confirming progress in a Claude Code self-hosted environment**

Self-hosted environments, in public beta on Team and Enterprise plans, run Claude Code cloud sessions on your organization's infrastructure through runner processes started with `claude self-hosted-runner`. Progress shows up both on claude.ai and in the runner's log.

*Where does the environment come from, and where is its status shown?* Both happen on the **Cloud environments** page at claude.ai/admin-settings/cloud-environments. To create one manually, select **New** under **Self-hosted environments**, enter a name, and select **Create**. An Owner must first turn on **Allow self-hosted environments**, or **New** isn't displayed.

*How does the admin page show that a runner connected?* The status reads **No runners deployed** at first and turns to **Healthy** within a few seconds of the runner's start. For the individual runner, open the environment's **Activity** tab and choose the **Runners** view.

*What if I can't open the admin page?* Read the terminal output. The line `Registered: runner_id=<runner-id>` appears when the runner has registered with its environment, after which it polls for work. It carries the same signal as the status change.

*Which host took my session?* A queued session goes to the next available runner, and that runner writes `Picked up session <session-id>` together with its active count and capacity. The host whose log contains the line is the one running the session.

*Where do I see what Claude is doing?* Follow the session's work and read Claude's replies at claude.ai/code.